Accenture, AnswerRocket, Caylent, Deloitte, KPMG, Lazer, Perficient, phData, Protiviti, Provectus, PwC, Sia Partners, and Tenex are among the implementation partners Anthropic lists for organizations that want help planning a deployment of its legal tools. Speaking with Anthropic's sales team is the other route. Either path serves an organization planning a rollout of Claude for Legal artifacts, the interactive tools in Anthropic's legal gallery.